**Q: I've been streaming Claude API responses for a while and want fine-grained streaming of tool inputs. Can I turn that on per tool, including Anthropic's bash tool?**

Per tool, yes; for bash, no. The tool definition property `eager_input_streaming` controls this. A value of `true` enables fine-grained input streaming for that tool, and `false` keeps standard buffered streaming. Add this property to the definition of the tool you want streamed that way:

```json
{
  "eager_input_streaming": true
}
```

Only user-defined tools support it. Anthropic-provided tools don't, whether they're client tools that your application runs, such as `bash_20250124`, or server tools that run on Anthropic's infrastructure, such as web search. Because the setting lives on each definition, one user-defined tool can use `true` while another uses `false`.